People who want to work alongside young people in their communities to co-create a more just world are the audience of one particular leadership development organization. Anthropic partnered with that organization on the Claude Academy course AI Fluency for K-12 Educators, and its name is Teach For America.